**`@tool` in the Claude Agent SDK**

`@tool` is the Claude Agent SDK's decorator for defining custom tools. It is a separate decorator from `@mcp.tool`, which belongs to the MCP Python SDK. Where `@mcp.tool` generates a schema from the function signature, `@tool` expects an explicit `input_schema` argument. Pydantic `Field` annotations on the signature are not how it receives the description of a tool's inputs.